**Q: Our token-counting calls still pass `output_format` with a JSON schema. Is that fine to leave in place?**

Plan to change it. On the Claude API's beta `POST /v1/messages/count_tokens` endpoint, the `output_format` body parameter, a schema that specifies Claude's output format, is deprecated and will be removed in a future release. Its replacement is `output_config.format`, so the schema moves under the `output_config` object. The format has a `type` of `"json_schema"` and a `schema` field holding your JSON schema:

```json
{
  "output_config": {
    "format": {
      "type": "json_schema",
      "schema": {
        "type": "object",
        "properties": { "ticker": { "type": "string" } }
      }
    }
  }
}
```

Send this fragment alongside `messages` and `model` in the request body.